Block types in `SELF_HOSTED_AGENT_PROXY_BLOCK_DANGEROUS_CLOUD_CALLS` on Claude Code's self-hosted Agent Proxy cover calls such as these:

- `secrets`: AWS Secrets Manager, Systems Manager API, KMS; Google Secret Manager, Parameter Manager, Cloud KMS.
- `credentials`: STS and IAM on both clouds; some AWS calls returning another service's token; Google API keys, `setIamPolicy`, services such as Cloud Build and GKE.
- `compute`: EC2, EBS; Compute Engine writes and serial console or screenshot reads.
- `storage`: S3 copies and batch deletes; some Cloud Storage copies.

With any type listed, some indirect calls fail too, such as AWS CloudFormation calls, Google Cloud batch requests, and form bodies sent to Google APIs.